**Troubleshooting: a document is missing from the pipeline's file list**

*Applies to:* the automated reporting pipeline in the Claude Cookbook notebook "Claude Skills for financial applications" (October 15, 2025), written in Python for `claude-sonnet-5-5`.

*Background.* The pipeline chains three document formats, each made with its own Skill: Excel analysis, then a PowerPoint summary, then PDF documentation. The notebook presents that chain as a production-ready way to automate complex reporting with optimized token usage. Each step yields a list of download results, and the summary prints them together:

```python
all_results = excel_results + ppt_results + pdf_results
for i, result in enumerate(all_results, 1):
    if result["success"]:
        print(f" {i}. {os.path.basename(result['output_path'])} ({result['size'] / 1024:.1f} KB)")
```

*Symptom.* "Generated Files" shows fewer entries than you expected, or the numbering jumps, yet the success message still appears.

*Cause.* A line is printed only when `result["success"]` is true. It shows the base name of `output_path` and `size / 1024` as KB. The index `i` counts every result, so a skipped one leaves a gap. The closing "executed successfully" message is printed unconditionally.

*What to check.* Loop over `all_results` and look at entries whose `success` is false. If you added a step, confirm that its results were concatenated into `all_results`.

*Related pitfall.* The average tokens per document is computed as `(pipeline_tokens['input'] + pipeline_tokens['output']) // 3`, where `pipeline_tokens` holds the running input and output totals. The 3 is the hard-coded document count, so it does not change when a file is skipped or a step is added.